The finance analyst at a logistics firm is building a monthly report and wants only the Claude API traffic that ran on the standard service tier, with any other tier left out of the totals.

Anthropic's Admin API handles this in its Messages Usage API, the token-level report at `https://api.anthropic.com/v1/organizations/usage_report/messages`. Adding the array query parameter `service_tiers[]` keeps only the tiers named in it. These Python parameters, sent in a GET request with an Admin API key (format `sk-ant-admin...`, from the Claude Console) in the `x-api-key` header, return standard-tier usage only:

```python
params = {
    "starting_at": "2025-05-01T00:00:00Z",
    "ending_at": "2025-06-01T00:00:00Z",
    "bucket_width": "1d",
    "service_tiers[]": ["standard"],
}
```

One warning matters if the analyst later compares these figures with spending. Priority Tier uses a different billing model: its usage can be tracked in the usage endpoint, but its costs never appear in the cost endpoint, `cost_report`.